Rotating an observability platform's secret has a failure mode on the Claude API: the update to the OpenTelemetry destination's headers is rejected, the destination goes on using the previous secret, and span delivery breaks once the platform revokes it. The rejection happens every time with a Console Admin API key and, by default, with other API keys as well. A person can avoid it by signing in to the `ant` CLI as an admin. An automated rotation job should instead authenticate as an admin-role service account with an `org:admin` token.